SEP-2596 (created 2026-04-17, Final), the feature lifecycle policy for the Model Context Protocol (MCP) specification, puts a condition on replacement features. When the migration path in a deprecation SEP names a replacement, that replacement MUST be Active in the revision where the deprecation takes effect. Active means part of the Current revision with no planned removal. The replacement does not have to ship earlier: it and the deprecation MAY land together in a single revision. While the documented replacement exists only in `draft`, though, the old feature is not deprecated under the policy.